A brand director at a furniture company is planning next season's campaign. Her company works with Claude, and she would like to know which partner offerings were recently added for people who do her kind of work, as opposed to engineers or security staff.

Anthropic's announcement of November 4, 2026 named three. The new listings for marketing and creative work in Claude Marketplace included AirOps, Runway, and Webflow. Claude Marketplace is where teams find partner tools and services to get more from Claude, and that update brought its total to over 25 partner agents and products. The director's shortlist from the announcement is therefore AirOps, Runway, and Webflow. If her company is an eligible enterprise customer, it can apply a portion of its committed Anthropic spend toward them.